**My shell variable ends up holding the agent ID wrapped in quote marks. How do I get the bare value from `ant`?**

Add `-r`, whose long form is `--raw-output`. When the result of `--transform` is a string, the Anthropic CLI (`ant`) then prints it without quotes, following jq semantics. The two flags work as a pair: `--transform` selects the field with a GJSON path, and `-r` unquotes it.

```sh
AGENT_ID=$(ant beta:agents create --name "My Agent" --model '{id: claude-sonnet-5-6}' \
  --transform id -r)
```

This creates an agent (a beta resource, hence the `beta:` prefix), extracts its `id`, and stores the unquoted string in `AGENT_ID`. The same pairing suits any scalar string you need to capture for later shell commands.